**Self-test: citation objects in the Claude API**

These questions concern Messages API responses to requests with citations enabled. A citation is an object that ties one of Claude's claims to a span in a supplied document.

**1. Which four fields can code rely on without knowing the document type?**
They are `type`, `cited_text`, `document_index` and `document_title`. Documents are numbered from 0. Each type adds its own start field and end field.

**2. A `page_location` citation shows `start_page_number` 5 and `end_page_number` 6. How many pages does it cover?**
It covers one, page 5. End values mark the first position after the span.

**3. Two `char_location` citations run 0 to 20 and 20 to 36. Do they share a character?**
No. Index 20 is excluded from the first and is the opening character of the second.

**4. A custom content document is built from a developer's list of text blocks. What indices identify its opening block alone?**
A `content_block_location` citation has `start_block_index` 0 and `end_block_index` 1, since the start is 0-indexed and the end is exclusive.

**5. A block's `text` is "water is essential" and its citation's `cited_text` is "Water is essential for life." Is this a defect?**
No. The first string is how Claude worded the claim, and the second is the document's exact passage.

**6. What is this streamed payload, and when does it appear?**

```json
{"type": "content_block_delta", "index": 0,
 "delta": {"type": "citations_delta",
           "citation": {"type": "char_location", "cited_text": "...", "document_index": 0, ...}}}
```

It is a citation for content block 0. It comes after that block's `content_block_start` and before its `content_block_stop`, among `text_delta` events that carry the same `index`.